**Q: Claude PowerPoint add-in, gateway with `gateway_api_format: anthropic`. Sign-in says it couldn't retrieve the model list. Why?**

On an LLM gateway with that format, the Claude for M365 add-in shows the "Enter model name" screen in two situations. Either the gateway's `GET /v1/models` response lists no Claude models, or the add-in's test requests to the listed models failed. The screen says it could not retrieve the model list in both cases, so the wording won't tell you which one applies. Look at the response itself.

If the list has no Claude models, your IT team can correct it or give you a model ID to enter on that screen. If Claude models are listed, entering an ID usually doesn't help, and IT needs to correct the list or allow your token to call those models.